**Programs that Claude Code starts on a developer's computer**

Claude Code starts several kinds of programs on a developer's computer: the shell commands that Claude runs, hooks, local MCP servers (hooks and servers that come from a plugin count too), and programs started by a mod. By default, each of them can reach the same files and services as the developer. For an administrator preparing computers for a HIPAA-ready organization on a Claude Enterprise plan, this default is the starting point, and narrowing it takes restrictions set in managed settings.